An engineer at a video-rendering service is moving a Claude agent's sandbox onto the company's GPU servers. Her launch checklist has one line under security: "handled by Anthropic, since it's a managed product."

That line needs rewriting. With self-hosted sandboxes in Claude Managed Agents, where the customer hosts the sandbox under `config:{type:self_hosted}`, four areas belong to the customer: hardening, egress, key custody and trust boundaries.

Her checklist should have an entry and an owner for each. Someone hardens the GPU servers. Someone decides on egress, the outbound network traffic that may leave the sandbox. Key custody needs a person responsible for how keys are kept, and the trust boundaries around the sandbox have to be drawn by her team. The page `https://platform.claude.com/docs/en/managed-agents/self-hosted-sandboxes-security.md` sets out what the customer owns versus what Anthropic cannot do.